# Briefing for Administrators: Claude Code 2.1.251

**Audience:** people who manage Claude Code settings for an organization.

**Default model.** On seat-based Enterprise subscriptions, version 2.1.251 made Opus 5 the default, matching other premium plans.

**Server-managed settings that need approval.** Four kinds of server-managed setting no longer apply until they are approved:

- settings that terminate sandbox TLS
- settings that route sandbox traffic through your own proxy
- settings that inject credentials
- settings that weaken sandbox isolation

The approval dialog for managed settings also became shorter, because it lists only the settings that changed since the user last approved them.

**Custom headers.** `ANTHROPIC_CUSTOM_HEADERS` requires approval under two conditions together: it comes from managed or project settings, and it sets a credential, org/tenant, routing, or API-behavior header. `Authorization` and `Host` are examples of such headers.

**Project environment variables.** The `env` block in a project-level `.claude/settings.json` stopped setting `CLAUDE_CONFIG_DIR`, `CLAUDE_CODE_TMPDIR`, and `TMPDIR`/`TMP`/`TEMP`. These variables belong in the shell, in user settings, or in managed settings.

**Spend visibility.** Developers behind a Claude apps gateway that has spend limits gained a Spend limit bar in `/usage`. Their status line also gained a field named `rate_limits.spend_limit`.

**Suggested checks:**

1. Look through project `.claude/settings.json` files for the directory variables named above and move any that you find.
2. Tell developers to expect an approval request if your settings include the sandbox changes or headers listed here.